**Gemini API `function` role and tool result order (notes in MCP SEP-1577)**

The Gemini API's `function` role is similar to OpenAI's `tool` role, according to SEP-1577, the Model Context Protocol (MCP) proposal that added tools to `sampling/createMessage`. The proposal also observed that Gemini had no concept of a tool call id and required tool results in the exact same order as the tool use parts. It suggested that an implementation could generate the ids itself and use them to reorder results when needed. SEP-1577 was created on 2025-09-30; as a Final historical record it does not reflect later changes.